Prompt caching on the Claude API reuses portions of a prompt that were already processed in an earlier call. A large system prompt, a document or a conversation history can be read from cache at a fraction of the standard input price, which lowers both cost and latency. Two operations are billed. A cache write is charged when content is first stored, and a cache read, also called a hit, is charged when a later request retrieves it. Both are priced relative to the model's base input price, and the read price varies by model.